**Q: I've been reading competitive-landscape reports for years and hate seeing the same number twice. Where do the figures actually live in an asset-comps map, the table or the text?**

The asset-comps synthesis phase in anthropics/life-sciences decides this by whether the drug has a row. If it has one in the Main rivals table or a category table, its paragraph doesn't repeat those figures. It says what they mean for the subject asset (the drug being mapped) and adds only what the row omits, such as durability, a subgroup or another adverse event rate. With no such row, the paragraph carries all the figures. One exception exists: a program sharing a group row in the Main rivals table has its figures in its Pipeline table row, not in the group's paragraph.